**Classic projects and new-experience projects**

A classic project in claude.ai bundles chats, and its ID starts with `claude_proj_`. A project in the new projects experience is one ongoing conversation in which Claude coordinates related work, and its ID starts with `chan_`. Both can carry project tags, the labels that classify Claude Enterprise usage and cost, through the beta Admin API. In a Python SDK call such as the following, a `chan_` ID goes in the position of the `claude_proj_` ID:

```python
import anthropic

client = anthropic.Anthropic()

project_tags = client.beta.organization.apps.projects.tags.retrieve(
    "claude_proj_01KGp4eZNug9ri4kE35RSppq"
)
```